Cost and active time can be read for a single thread of a Claude Managed Agents (beta) session, not only for the session as a whole. A Go or C# developer finds them as `ListCost` and `ActiveSeconds` on the thread's `Usage`, while a PHP or Java developer reads `listCost` and `activeSeconds`. These are the SDK names for `list_cost` and `active_seconds` in the thread's `usage` object. For the session's total cost, use the session-level value, since thread values won't add up to it exactly.